A new restaurant chain wants to order from Amira's commercial kitchen-equipment company on account, and she has to decide how much to extend. She wants a suggested figure, the reasons behind it, and a picture of how the chain pays its bills.

With D&B Finance Analytics in Claude, she can ask two questions that its marketplace listing gives as examples. To evaluate a credit recommendation: "What is the recommended credit limit for [Company Name], and what factors contributed to that recommendation?" To assess business risk: "Summarize the financial risk, payment behavior, and predictive risk indicators for [Company Name]." Amira puts the chain's name where the brackets are. The first prompt covers the limit and its contributing factors, and the second covers the wider risk summary. Both depend on her company holding a D&B Finance Analytics license, which the product requires.